# Self-test: thinking and advice on Claude Opus 5.6

**1. A Messages API request to Claude Opus 5.6 has no `thinking` field. Does the model think?**
Yes. Leaving out `thinking` (`Thinking` in C# and Go) and setting its type to `"adaptive"` give the same result: adaptive thinking is on.

**2. Which setting changes the amount of thinking, and what is its default?**
It is `output_config.effort`. Claude Opus 5.6 accepts `low`, `medium`, `high`, `xhigh` and `max`, and defaults to `medium`.

**3. A script written for Claude Opus 5 sends `thinking={"type": "disabled"}` to save tokens. What happens on Claude Opus 5.6?**
The API returns a 400 error that begins `"thinking.type.disabled" is not supported for this model.` Remove the field or use the type `"adaptive"`, then set `output_config={"effort": "low"}`.

**4. Why can Python code that reads `.text` from the first content block break?**
A Claude Opus 5.6 response can put `thinking` blocks first. Select blocks by type:

```python
for block in response.content:
    if block.type == "text":
        print(block.text)
```

**5. An app sends thinking blocks back and also rewrites an earlier user message. Is that safe?**
No. When thinking blocks are sent back to Claude Opus 5.6, earlier turns must stay unchanged, or the request can return a 400 error.

**6. A Claude Opus 4.7 service logs the text from the advisor tool (beta). What changes?**
Every advisor model supported for Claude Opus 5.6 returns encrypted advice, so the code that reads the text needs an update. The same holds for code from Claude Opus 4.8, Claude Opus 4.6 and Claude Sonnet 5.